On her laptop, a developer's autonomous changelog writer for an open-source charting library works fine. Now she wants it to run in the project's nightly CI pipeline and is unsure whether her browser sign-in is the right approach there.

For Claude Managed Agents (beta) on the Claude API, the advice depends on where the code runs. Local development is the case where signing in with Anthropic's `ant` CLI is recommended:

```bash
ant auth login
```

The command opens a browser, and afterward the SDK and the CLI use those credentials automatically unless `ANTHROPIC_API_KEY` is set.

Code that runs in CI, or on a server with an identity provider, should use Workload Identity Federation instead. She therefore keeps the CLI sign-in for work on her laptop and sets up Workload Identity Federation for the nightly pipeline.